Claude Cowork, Anthropic's desktop product for agentic knowledge work, lets Claude work across both Excel and PowerPoint. Claude carries context from one application to the other. As a result, an analysis and the deck that presents it can be produced in a single session, as Anthropic's guide on deploying Claude across an organization describes.